**Short-answer exercises on memory stores in Claude Managed Agents**

A memory store is a beta Managed Agents resource that lets an agent keep information between sessions. Answer each question before reading the response.

**1. Name the platforms on which a memory store call needs `agent-memory-2026-07-22`.**
There are three: the Claude API, Claude Platform on AWS, and Claude Models on Google Cloud (Anthropic managed). Amazon Bedrock doesn't use this beta header.

**2. A system prompt tells an agent on Amazon Bedrock to look for its memories in a directory of the sandbox. What is wrong?**
Amazon Bedrock doesn't mount the store as a directory in the sandbox. The agent gets to the store through memory tools that the service runs.

**3. Give two ways in which Claude Platform on AWS differs from Amazon Bedrock for memory stores.**
The beta header differs: `agent-memory-2026-07-22` on Claude Platform on AWS, `managed-agents-2026-04-01` on Amazon Bedrock. Each also has a condition of its own. Claude Platform on AWS doesn't let sessions on self-hosted environments attach stores, while Amazon Bedrock relies on service-run memory tools. They are distinct platforms despite the shared cloud provider.

**4. Which endpoints do the data handling terms for Managed Agents memory apply to, and what are the terms?**
They apply to `/v1/agents`, `/v1/sessions` and `/v1/environments`. The terms are no HIPAA eligibility and no eligibility for zero data retention (ZDR), apart from self-hosted Managed Agents under Legacy ZDR.